An Enterprise plan member who doesn't see the Cowork side panel in Chrome, and gets the classic experience instead, should contact their admin. The Cowork version appears only after an owner or admin enables Cowork in the cloud along with Claude in Chrome for the organization. On Pro, Max, Ultra, and Team plans, the side panel of Claude in Chrome runs as a Claude Cowork session.